A shop owner who wants to know which products deserve marketing attention can ask a question as plain as "What should I push this month?" That exact question, posed by a sample vintage clothing boutique, triggers a worked example in which past sales are turned into a content brief for the owner to approve. The example is the file `retail-boutique-example.md`, a reference for the content-strategy skill in the Small Business plugin that Anthropic keeps in the anthropics/knowledge-work-plugins repository on GitHub.